Deshawn looks after the network at a game studio. While debugging traffic he notices that big outgoing requests from developers' Claude Code sessions are now compressed, even on machines where telemetry is switched off. He would like to rule compression out as a factor.

Claude Code 2.1.300 made this change. Large requests to api.anthropic.com now use gzip compression even when telemetry is disabled, so turning telemetry off doesn't leave those request bodies uncompressed.

Compression has its own switch, an environment variable that turns it off:

```bash
CLAUDE_CODE_GZIP_REQUEST_BODIES=0
```

Deshawn sets it on a test machine and reruns his check. If the variable is left alone, large requests to api.anthropic.com go out gzip-compressed.